Gareth administers Claude Code for an engineering department and locks one kind of customization, MCP, in managed settings:

```json
{
  "strictPluginOnlyCustomization": ["mcp"]
}
```

The next morning a developer reports that a plugin folder in `~/.claude/skills/` has stopped loading, although it holds only agents and hooks and no MCP server.

This follows from the setting. When an administrator sets `strictPluginOnlyCustomization` to `true`, or to an array naming one or more kinds of customization to lock, Claude Code skips plugin folders in `~/.claude/skills/` and in a project's `.claude/skills/`. These folders come from the user or the repository rather than from a marketplace. The whole plugin is skipped when any one kind is locked, whichever components the plugin has.

Gareth can tell the developer to add the plugin to a marketplace the organization allows and install it from there.